"How does this impact our thesis?" is asked of every key metric that lands above or below estimates, in either direction. The other questions differ. An upside result prompts a look at its driver, its durability (one-time versus sustainable) and whether management raised its forward guidance. A shortfall prompts a look at what went wrong, whether the problem is limited to the company or runs across the industry, and whether management is acting to correct it. This question set is the beat/miss analysis, Step 5 of the earnings-analysis skill in Anthropic's earnings-reviewer plugin.